Redaction in a memory store targets a memory version, through a POST to /v1/memory_stores/{memory_store_id}/memory_versions/{memory_version_id}/redact. What comes back in Go is `*anthropic.BetaManagedAgentsMemoryVersion`, the same type that fetching a version produces. The Anthropic Go SDK places this beta operation on the `MemoryVersions` sub-service as `client.Beta.MemoryStores.MemoryVersions.Redact`, which expects the version's ID as its only positional string.

```go
// params is an anthropic.BetaMemoryStoreMemoryVersionRedactParams
version, err := client.Beta.MemoryStores.MemoryVersions.Redact(ctx, memoryVersionID, params)
```